`AnthropicIOException` is thrown by the Claude C# SDK when a connection fails before any response arrives. Errors that the API does send use other classes in `Anthropic.Exceptions`. An error event in a stream becomes `AnthropicSseException`, while `AnthropicServiceException` catches those stream events together with every error response. `AskClaudeAsync` below represents application code.

```csharp
try { await AskClaudeAsync(); }
catch (AnthropicSseException) { /* error event in a stream */ }
catch (AnthropicServiceException) { /* error responses */ }
catch (AnthropicIOException) { /* no response arrived */ }
```